**Hooks, local MCP servers, and mods in Code sessions**

Hooks, local MCP (Model Context Protocol) servers, and mods run outside the sandbox in Code sessions in Claude Desktop on third-party (3P). Code is the embedded Claude Code interface, and its sandbox is the mechanism through which folder and network limits reach shell commands. Because these three kinds of components aren't inside the sandbox, an administrator setting up Code should limit which of them run.